**Our legacy system has regulatory compliance patterns baked into the code. I assumed using Claude Code for security fixes would mean stripping those out and rebuilding them later. True?**

That isn't how Anthropic describes it. On its code modernization page, under "security and compliance updates," Anthropic says teams use Claude Code to identify and patch vulnerabilities while maintaining the regulatory compliance patterns embedded in legacy systems. In Anthropic's description, the compliance patterns already built into the old code are kept in place as vulnerabilities are found and patched. This is one of five uses Anthropic lists for eliminating technical debt faster with Claude Code.